**Q: "Invalid authentication token" in Claude for Excel, connected through our gateway. Meaning?**

Your auth token is invalid or has expired. The Claude for M365 add-ins on a third-party platform can report this condition as 401 Unauthorized, "Authentication failed", or "Invalid authentication token". On an LLM gateway connection, where the add-in uses a gateway URL and an API token supplied by your IT team, the step to take is to confirm the token with that team.

Hold off on logging out until you've done so. Logging out deletes saved Outlook conversations, and it won't clear a 401 while the connection details and the sign-in are unchanged. If IT gives you a new token, signing in again can then help.